Does the text that a developer supplies at the start of Claude's turn have to end on a complete element? It does not. One Claude API sales-report example cuts the supplied text off at `<metric name=`, so the first thing Claude generates is `"total_revenue">$842,567.00</metric>`, and the generation ends with `</report>`. The supplied text is a prefill of the `Assistant` turn, here one that stops in the middle of a tag. Claude Mythos Preview and Claude 4.6 and later models cannot be prefilled.